**What directory data can I pull out of a Claude Enterprise organization through the Compliance API?**

*I'm new to the Compliance API and assumed it only covered chats and activity logs. Does it tell me who is in the organization too?*

It does. The Compliance API has directory endpoints that describe a Claude Enterprise organization's structure: the organizations linked under it, the users in each one, and the roles defined on each. They also return groups and group members, whether those are role-based access control (RBAC) groups or groups provisioned through SCIM (System for Cross-domain Identity Management). Teams use this data to seed user lists for eDiscovery, to build reporting dashboards, and to reconcile group membership against an external system of record.